**The signature of a `thinking` block in a paused turn**

The signature on a `thinking` block depends on whether the block is finished when Resumable Messages is enabled. Resumable Messages is a Claude API beta, sent with the `resumption-2026-10-08` header, in which a turn can pause and be continued later with a token. If the pause falls partway through a `thinking` block, that block is incomplete and has no signature. The signature arrives at the point when the block completes.